**Q: On our self-hosted runner, a Claude Code session sometimes kicks off `claude -p` inside itself, and that inner run has a separate session ID and transcript. Can it share the outer session's?**

It can. Set the environment variable `CLAUDE_CODE_DISABLE_NESTED_SESSION_ID` to `1` in the self-hosted runner's environment:

```bash
export CLAUDE_CODE_DISABLE_NESTED_SESSION_ID=1
```

With that in place, a `claude -p` run that starts inside a session takes on the ID and transcript of that enclosing session rather than using its own. The variable requires Claude Code v2.1.317 or later.